Hotel Wi-Fi drops for a few seconds, and a travel consultant's itinerary planner loses its live feed from an agent that is still comparing train connections. The PHP backend has to rejoin the run in progress.

Claude Managed Agents, reached through `$client->beta` in the PHP SDK, sets an order for this. A session's event stream carries only events that occur after it opens, so the stream comes first:

```php
$streamingClient = new GuzzleHttp\Client(['stream' => true]);

$stream = $client->beta->sessions->events->streamStream(
    $session->id,
    requestOptions: ['transporter' => $streamingClient],
);
```

Once open, the stream buffers what arrives. Step two is listing the session's past events with `$client->beta->sessions->events->list($session->id)` and collecting their IDs as a dedupe set. Step three is iterating `$stream` and skipping IDs already collected. The streaming Guzzle transporter is required here, because PHP's default buffered PSR-18 client never returns for an open-ended session stream.